**`paused` and `resumed` in `meeting_assistant_updated`**

`paused` and `resumed` are values of the `action` field on the `meeting_assistant_updated` activity in the Claude API's compliance feed, `GET /v1/compliance/activities`. Both record only the request made to the Claude Meetings assistant, and that request may not take effect. For a `paused` record, the `actor` is the system when someone in the meeting asked the assistant itself to pause.